**Post-incident review: a TypeScript catalog job, one crash and one false alarm**

*Background.* A retailer's service writes product descriptions with Claude. Live edits use the Messages API through the TypeScript SDK, and a nightly run uses the Message Batches API. Both reuse a long brand guide through prompt caching, which lets requests resume from a shared prompt prefix.

*The crash.* After an SDK upgrade, live edits failed with `TypeError: Cannot read properties of undefined (reading 'messages')`. The failing line predated the upgrade:

```typescript
client.beta.promptCaching.messages.create(/* ... */);
```

This error typically follows an SDK upgrade or the use of an outdated code example. Prompt caching is reached through the regular method with no beta prefix, so the fix was one line:

```typescript
client.messages.create(/* ... */);
```

A search of the company's Python scripts turned up the equivalent outdated form, `client.beta.prompt_caching.messages.create(**params)`, which the team replaced with `client.messages.create(**params)`.

*The false alarm.* While verifying the fix, an engineer saw that `cache_read_input_tokens`, the usage field counting tokens retrieved from cache, was zero for some requests in the nightly batch, and suspected a second bug. None existed. The Message Batches API supports prompt caching, but its cache hits are best-effort, because asynchronous batch requests can be processed concurrently and in any order.

*Actions.* The team removed the beta-prefixed calls from its internal examples and changed its monitoring so that a single batch request without a cache hit no longer raises an alert.